Every time someone new contributes to his game engine, Tomasz types the same notes: add tests, document the feature, include the license header. He wants those points covered thoroughly without scaring people away.

The Claude Code Action solutions guide (`docs/solutions.md` in `anthropics/claude-code-action`) includes an external contributor review workflow whose example prompt asks Claude for this:

```yaml
Please provide a comprehensive review focusing on:
- Compliance with project coding standards
- Proper test coverage (unit and integration)
- Documentation for new features
- Potential breaking changes
- License header requirements

Be welcoming but thorough in your review. Use inline comments for code-specific feedback.
```

The emphasis is on onboarding and standards, and the expected output is a detailed review that helps new contributors understand project standards. One caveat applies to Tomasz: as written, the workflow doesn't run Claude on fork pull requests, which is where first-time contributors' pull requests come from.